**Bought extra usage, still stopped**

Farah, an indie app developer on a Max plan, turned on paid extra usage before a launch. On release day Claude Code stopped anyway:

```text
You've hit your monthly spend limit · raise it at https://claude.ai/settings/usage?from=cc_cli_limit_message
```

On a plan with included usage, this means the request needed usage credits, the additional usage billed beyond the plan's allowance, and those credits have reached a spend limit.

A request needs usage credits in two situations. One is that a usage window of the plan, such as the session or weekly allowance, has run out. The other is that only usage credits pay for the request, for example a request to a model that bills to usage credits.

On Max, Farah raises the limit in **Settings > Usage** on claude.ai or runs `/usage-credits`.